Established tunnel connections stay up when a connector token is rotated through the Claude API. What changes is that the previous token can no longer open new connections, so a restarted connector has to be given the new value. Rotation is therefore not a way to cut connections that already exist. This is how the Rotate Tunnel Token endpoint, `POST /v1/tunnels/{tunnel_id}/rotate_token`, behaves. It is part of the Tunnels API research preview, which needs `anthropic-beta: mcp-tunnels-2026-06-22` and can change with no deprecation period.